How many ways can one Claude cost report be sliced? A developer at a furniture marketplace wants project, model, and three labels for country, brand, and channel, and fears that this uses up every slot.

The Usage and Cost Analytics API allows five dimensions in `group_by`. In reports by project and project tag (beta, header `analytics-usage-cost-2026-08-24`), `claude_project_id` counts toward those five and project tags don't.

```text
group_by[]=claude_project_id
group_by[]=model
group_by[]=tags.claude_project[country]
group_by[]=tags.claude_project[brand]
group_by[]=tags.claude_project[channel]
```

These five entries use two of the five dimensions. Project tags have a separate cap, which is up to 5 when `time_bucket_width` is `1d` or unset. Because `model` is also grouped, this request needs `ending_at`, can span at most 3 days, and can't use `1h` or `1m` buckets. A request that breaks a limit returns a `400` error.